# How the Zoom Plugin Maps Classic OAuth Scopes to APIs

The Zoom plugin is a partner-built Claude plugin for planning, building and debugging Zoom integrations. It lives at `partner-built/zoom-plugin` in Anthropic's knowledge-work-plugins repository on GitHub. One of its reference files, `skills/oauth/references/classic-scopes.md`, is sourced from Zoom's developer docs and catalogs Zoom's classic OAuth scopes. A scope is a named permission, and each entry gives the scope name, a short description and, where listed, the APIs associated with it. Entries are grouped into categories, among them Zoom User, Zoom Video Management, ZoomCommerce and ZoomVirtualAgent.

The Zoom User category holds two scopes, both about divisions. `division:read:admin`, described as "View divisions", is associated with List divisions, Get a division and List division members. Its counterpart, described as "View and manage divisions", is printed as `division:wirte:admin`, with "wirte" where "write" would be expected. That entry covers five APIs: Create a division, Update a division, Get a division, Assign a division and Delete a division.

Zoom Video Management is built from four scope families: `video_mgmt_channels`, `video_mgmt_file`, `video_mgmt_playlists` and `video_mgmt_videos`. They are not symmetrical. Channels and playlists each come with read and write scopes, the file family is write-only, and the videos family is read-only. Every one of these scopes is paired with an `:admin` variant whose list of associated APIs is the same as that of the plain scope.

Under ZoomVirtualAgent, `zva:read:km_kbs` carries the description "View your knowledge bases and articles". An app holding it can view that content through three APIs: Get article, Get articles and Get sync.